Volunteers at a food bank chat with a Claude-based planning tool. A new add-on for building inventory spreadsheets has two faults. When a coordinator merely wants to talk through last month's spreadsheet numbers, the add-on kicks in anyway. When it runs with nothing else installed, it points to a template that is nowhere in its folder.

The add-on is an Agent Skill (a directory with `SKILL.md` and bundled files), and each fault falls under its own evaluation dimension. Triggering accuracy asks whether the Skill activates for the right queries and stays quiet for unrelated ones; firing at every mention of a spreadsheet fails it. Isolation behavior asks whether the Skill works correctly by itself; referencing files absent from its directory fails it.

The developer should gate deployment on both: try discussion-only queries, and run the Skill alone.